Members of a quilting club upload pattern scans to be turned into instructions by Claude, and the site's code reads status numbers by hand to decide what to tell them. The Claude API's Java, PHP, and Ruby SDKs already raise a named class for each of these rejections:

| Status | Java and PHP | Ruby |
| --- | --- | --- |
| 400 | `BadRequestException` | `BadRequestError` |
| 404 | `NotFoundException` | `NotFoundError` |
| 409 | `ConflictException` | `ConflictError` |
| 413 | `ContentTooLargeException` | `ContentTooLargeError` |
| 422 | `UnprocessableEntityException` | `UnprocessableEntityError` |

The 413 row suits a "this upload is too big" message. It corresponds to `request_too_large`, which the first-party Claude API returns when a Messages API request exceeds 128 MB. The 400 row usually points to the format or content of the request, though the API also returns 400 when usage reaches a spend limit set on the organization or workspace.